`content_too_large` isn't reserved for PDFs. Claude's web fetch tool can also return it for content that is neither text, HTML nor PDF, a ZIP file for example, when the API estimates that the content won't fit in the remaining context window. Fetches that come from dynamic filtering skip this check. Dynamic filtering, where Claude writes and runs code to filter fetched content, needs `web_fetch_20260209` or later and works with Claude 4.6 and later models and Claude Mythos Preview.